**`agent.thread_context_compacted` turned up in my Bedrock session log. Is that an error?**

It is a notice rather than an error. On the session event stream for Managed Agents on Amazon Bedrock (beta Claude API), `agent.thread_context_compacted` indicates that context compaction occurred during the session. Compaction here means summarization of the context.

The event object, `BetaManagedAgentsAgentThreadContextCompactedEvent`, has three fields: `type`, `id`, and `processed_at`, a date-time timestamp of when the compaction was processed. It tells you that compaction happened and when, and none of those fields holds the summary text. Problems during session execution are reported by a separate event, `BetaManagedAgentsBedrockSessionErrorEvent`.